**Q: I deployed managed settings for the Claude Code terminal tool in Claude for Government. Claude Desktop is a separate app, so it ignores them, right?**

That assumption is wrong. Claude Desktop runs Chat, Cowork, and Code through its own Claude Code, and that copy reads the managed settings you deployed to the device. What it reads includes the proxy values in the `env` block and any `requiredMaximumVersion` you set, so account for Claude Desktop when you choose them.

Sign-in is separate, though. Claude Code in Claude Desktop's **Code** tab signs in through Claude Desktop and is turned on by the **Code in Claude Desktop** switch, not the **Claude Code** switch. The **Claude Code** switch turns on Claude Code itself, which is in early access in Claude for Government.